Waiting until at least one background call is done, but no longer than a set number of seconds, is a step in a Python async tool loop for the Claude Messages API. After the pause, the loop drops every done future from its dict of running calls and turns each into a `tool_result`, using `future.result()` on success or `future.exception()` on error. The call that provides the pause comes from `concurrent.futures`:

```python
futures.wait(running.values(), timeout=seconds, return_when=futures.FIRST_COMPLETED)
```